Jun's company already has the Claude Office add-in deployed to everyone through M365 Admin Center. He thinks he has found the error in its configuration and has a corrected manifest, but he wants proof that it works before sending it to the whole company. His worry is that his own computer will keep loading the company-wide version.

According to the debug command of Anthropic's claude-for-msft-365-install plugin, a locally sideloaded manifest wins over a centrally deployed one with the same `<Id>`. Sideloading means pointing Office at a manifest file on the local machine, and `<Id>` is the add-in's identifier in that file.

Jun keeps the `<Id>` unchanged, sideloads the corrected file, and fully quits and reopens Office, so his machine uses the local copy. This makes sideloading a fast way to test a manifest fix before re-uploading it to Admin Center.